Decision & Notification, the second subskill of the Prior Authorization Review Skill in Anthropic's anthropics/healthcare repository, has an execution flow of five steps. Step 1 loads the assessment produced by Subskill 1. Step 2 confirms or overrides its recommendation. Step 3 generates the content specific to the decision. Step 4 creates the decision waypoint, the file `waypoints/decision.json` that holds the final decision record. Step 5 displays a final summary to the user.